Is the product a conversation window or an agent working through tool calls? The answer points to what a Claude API stream should carry during thinking. Someone watching an agent is served by brief notes on progress between one tool call and the next, which some models produce. Someone chatting is served by a summarized, readable account of the thinking, although certain models send it only after thinking finishes, leaving the pause as empty as before. Both behaviors are selected through `display`, a field on the thinking configuration.